The orchestrator strategy, a Claude Platform architecture in which one model delegates work to a worker model, did not pay on harder browsing work in Anthropic's measurements. On the full BrowseComp set, a benchmark for browsing agents, Claude Fable 5 alone reached the accuracy of the orchestrator configuration measured there at 22% to 30% lower cost. Delegation had saved money on 10 routine BrowseComp problems, but that result did not carry over to the full set.